**Q: What happens in OpenShell 0.1.2 when a network rule has an empty binaries list: everything or nothing?**

OpenShell's tools disagree. The prover reads a rule that lists no binaries as matching no program, so it proves inside any ceiling (the signed limit on an agent's network access), while `openshell policy update` calls the same rule "any binary". When the openshell-policy reference in claude-quickstarts tried it on a live 0.1.2 sandbox, the rule matched no program: curl and a copy of curl were both denied, and the same endpoint with curl listed let curl through. That behavior rests on `require_binary_identity`, so the reference's `Enforced` answers `unsupported` for such a rule unless the boundary holds it too.